**Q: Hi! I'm new to the commerce-agents repo. Where are the merchant agent's data types, and what goes in a metric if my store just doesn't have that number? A zero?**

Not a zero. In snapshots and series, a figure that the store cannot supply is `None`, accompanied by a `note`. The repository's `docs/backends.md` covers what to return in that case.

The data types are in `types.py` of the `merchant_agent` package, found at `merchant-agent/core` in Anthropic's anthropics/commerce-agents. That module defines listings, snapshots and series, `DataLimitation`, alerts, issues, pricing context, campaigns and drafts. It also defines `StagedChange`, `MerchantSessionContext` and `MerchantSessionState`. For listings, it covers a family's `options` and its `variants`, which carry `option_values` and `variant_of`.